**After IT rolled out a Claude Code policy, the hooks in our repo's `.claude/settings.json` stopped firing, including our release approval gate. What happened?**

Check whether the managed settings, the admin-deployed Claude Code file, contain `"allowManagedHooksOnly": true`. Under that key, hooks in user, project and local settings don't run, and team hooks committed in a repo count as project settings. What still runs are hooks defined in managed settings, Agent SDK hooks, and hooks from plugins that the managed settings force-enable. To keep the gate enforced, define it in the managed `hooks` block:

```json
{
  "allowManagedHooksOnly": true,
  "hooks": {
    "PreToolUse": [
      {
        "matcher": "^mcp__.*__release$",
        "hooks": [
          { "type": "command",
            "command": "/opt/example-corp/claude-hooks/release-gate.sh",
            "args": [],
            "onFailure": "block" }
        ]
      }
    ]
  }
}
```

The `onFailure` field needs Claude Code 2.1.295 or later.